**Q: Evaluating an Agent Skill seems to involve four different JSON files. Do I really have to write all of them up front?**

You don't. The main file you author by hand is `evals/evals.json`, which lives inside the skill directory and holds your test cases.

The remaining three are produced during the eval process: `grading.json` records the results of assertions (pass/fail checks), `timing.json` records tokens and duration, and `benchmark.json` holds aggregated statistics. They can be produced by the agent, by scripts, or by you as the skill author, so writing them yourself is one option among three. Before the first run, your job is the prompts and expected outputs in `evals/evals.json`.